Priya is writing the first mapping layer for a clinic app. She has a lab code, a diagnosis code, a drug code and a clinical term, and each needs a label that says which vocabulary it comes from. In FHIR, that label is the coding system URL, placed in the `system` field beside the code.

The fhir-developer skill in Anthropic's Claude for Healthcare plugin (the anthropics/healthcare repository) lists the URLs for four widely named vocabularies:

| System | URL |
|---|---|
| LOINC | `http://loinc.org` |
| SNOMED CT | `http://snomed.info/sct` |
| RxNorm | `http://www.nlm.nih.gov/research/umls/rxnorm` |
| ICD-10 | `http://hl7.org/fhir/sid/icd-10` |

A LOINC entry therefore pairs the URL with the code:

```json
{"system": "http://loinc.org", "code": "8480-6"}
```

Priya copies the four strings exactly as listed. All begin with `http://`, and each sits on a different domain.